A theater's ticketing assistant gets a rush of chats on the morning a show goes on sale. The engineer moved history summaries off the chat path and assumed that this behind-the-scenes work would not touch the account's rate limits.

That assumption is wrong for background compaction, the Claude API beta (header `compact-2026-09-04`) in which a compaction request produces a summary while the conversation continues on its full history. The compaction request counts against rate limits like any other request. While it runs, the application has two requests open at once: the compaction request and the conversation's own request.

The engineer should include compaction requests in the capacity plan for the sale. Per conversation, the extra load is one request at a time, because a new compaction request isn't started until the pending one has been swapped in or has failed.